On a device running a Claude Desktop version older than 18.19841.0, a single update, restart or proxy key in an MDM profile could make the app disregard local, bootstrap server and Enterprise Admin Console values for many other keys. Those versions treated most such settings as one group. The way to handle them is to leave nothing to other sources and place all of the app-behavior keys that the organization uses in the profile.